While working on a poster, mockup, web page, or slide deck in Claude Desktop for Claude for Government, a user may get a request from Claude to make the new item or to save an edit to an existing one. The user answers that request by clicking **Create** or **Update**. This confirmation step belongs to the Design and Slides beta, available from version 6.6395.0 once administrators enable it.